Getting from an approved GitHub issue to a deployed preview involves three automated stages in the Long-Horizon Coding Agent Demo (anthropics/riv2025-long-horizon-coding-agent-demo, archived after AWS re:Invent 2025). Finding issues that have been approved is the work of `issue-poller.yml`. Calling AWS Bedrock AgentCore so the agent can build is done by `agent-builder.yml`. Publishing the finished app to CloudFront belongs to `deploy-preview.yml`. All three are GitHub Actions workflows kept under `.github/workflows/`.